**Q: Switching to the async client in the Anthropic Python SDK. Do my `@beta_tool` functions for the tool runner stay the same?**

They need two changes. `@beta_tool` is the decorator that defines a tool for the tool runner, the beta helper that runs tools when Claude calls them. With the async client, swap it for `@beta_async_tool`, and declare the function with `async def` instead of `def`. A tool for the async client looks like this:

```python
@beta_async_tool
async def calculate_sum(a: int, b: int) -> str:
    """Add two numbers together.

    Args:
        a: First number
        b: Second number
    """
    return str(a + b)
```